**Q: Can I run the claude-code-security-review scanner on my laptop against one PR? Where are the docs?**

Yes, the scanner can be run locally against a specific pull request. Under its "Local Development" heading, the README of anthropics/claude-code-security-review points to the evaluation framework documentation at `claudecode/evals/README.md`. That file sits in the `claudecode/evals/` directory, which the repository's architecture overview labels as "Eval tooling to test CC on arbitrary PRs." The top-level README gives no local commands for this and defers to that document. Local use is separate from the GitHub Actions setup of the Claude Code Security Reviewer, which follows the Quick Start guide and handles its dependencies automatically.